Users of a gardening advice app ask questions about planting guides, and the guides are served as resources by a Model Context Protocol (MCP) server. The Python developer reads a guide through his own MCP client and wants to place it directly inside the message he sends to Claude, next to the user's question.

The Anthropic SDK's client-side MCP helper `mcp_resource_to_content(resource)` fits, because it converts an MCP resource to a Claude API content block that can be included in a message. He imports it from `anthropic.lib.tools.mcp` and passes it the resource returned by `mcp_client.read_resource(uri=...)`.

The same conversion has a different name in each SDK language:

- TypeScript: `mcpResourceToContent(resource)`
- C#: `BetaMcp.ResourceToContent(resource)`
- Go: `mcp.ResourceToBlock(resource)`
- Java: `BetaMcp.mcpResourceContents(resource)`
- PHP: `BetaMcp::resourceToContent($resource)`
- Ruby: `Anthropic::Mcp.resource_to_contents(resource)`